**The `async_tools` parameter of Create Deployment**

`async_tools` is an optional body parameter of `POST /v1/deployments` in the Claude API's beta Managed Agents, and it applies to each session created from the deployment. With `{"type": "enabled"}`, the agent can keep working and respond to messages while its tool calls run. With `{"type": "disabled"}`, which is the default, the agent waits for tool results before resuming work. Choosing `enabled` returns a 400 if a model that the agent can use does not support async tools.

```json
"async_tools": {"type": "enabled"}
```